**Verify the response when offboarding an admin by script**

A failed request to remove access leaves that access in place, so offboarding code should confirm that each removal succeeded. This matters when the person leaving a Claude Console organization is an admin. The removal is supported, but it needs the right credential, and a few organizations answer with a 400 error no matter what credential is used, so switching credentials won't help there. These are the conditions on removing organization admins with the Admin API.